# How to check Claude Code's proxy and certificate settings before the first request

Most network mistakes in Claude Code stay hidden at startup. A proxy address that points to the wrong host, or a certificate path that points to the wrong file, usually surfaces as a connection or certificate error on some later request. One case fails early: when a proxy URL from your shell or `~/.claude/settings.json` can't be parsed, launch stops and the error names the variable to fix. The steps below catch the rest.

1. Start a session with debug logging.

   ```bash
   claude --debug
   ```

2. Open `~/.claude/debug/<session-id>.txt`. The debug output is written there, not to the terminal. To choose the location yourself, pass `--debug-file <path>`.

3. Find one confirmation line for each file you configured: the custom Certificate Authority (CA) file, and the client certificate and key used for mutual TLS (mTLS).

   ```text
   CA certs: Appended extra certificates from NODE_EXTRA_CA_CERTS (/etc/ssl/certs/corp-ca.pem)
   mTLS: Loaded client certificate from CLAUDE_CODE_CLIENT_CERT
   mTLS: Loaded client key from CLAUDE_CODE_CLIENT_KEY
   ```

   A file that couldn't be read produces a `Failed to read` or `Failed to load` line, with the reason, in place of its confirmation.

4. Run `/status` in the interactive session. **Proxy** displays the active proxy URL and flags a value that can't be parsed as invalid and ignored. **mTLS client cert** and **mTLS client key** are listed only if those files loaded; when either row is absent, the load failed and the debug log explains why.

5. Treat the **Additional CA cert(s)** row differently. It prints the `NODE_EXTRA_CA_CERTS` path without testing whether the file loaded, so the `CA certs:` line from step 3 is the evidence for that file.